# Worked Example: A Zoom Bot That Posts in Chat

Suppose a team wants a bot that appears in the participant list of its own Zoom meetings and sends chat messages. The Meeting SDK Bot (Linux) guide in the partner-built Zoom plugin (anthropics/knowledge-work-plugins) recommends a Meeting SDK bot for interaction, local recording control, visibility or your own meetings. It reserves an RTMS bot, an invisible read-only service, for observing or transcribing only, minimal resource usage, invisible operation or external meetings. This team needs the Meeting SDK.

The team follows the eight steps in `main()` of the guide's C++ example:

1. Load the configuration.
2. Call `InitSDK(initParam)` with `strWebDomain` set to `"https://zoom.us"`, `emLanguageID` to `LANGUAGE_English` and `enableLogByDefault` to `true`, exiting unless it returns `SDKERR_SUCCESS`.
3. Put a JWT generated from the SDK key and secret into `AuthContext.jwt_token`, pass it to `SDKAuth` on the service from `CreateAuthService()`, and wait for the auth callback.
4. Fetch meeting info and an OBF ("on behalf of") token from the REST API.
5. Join with retry.
6. Let SDK callbacks handle `StartRawRecording`, subscription and reconnection.
7. Run the event loop until the meeting ends.
8. Clean up the bot, then the SDK.

```cpp
bot.runEventLoop();

bot.cleanup();
CleanUPSDK();
```

Now suppose the bot reconnects several times during a meeting and gives up. Following the guide, the team raises `reconnect_max_attempts` (for example from 3 to 5), increases `reconnect_base_delay_ms` if the network is slow, and checks the server's network stability. It also monitors CPU and memory, since insufficient resources can cause disconnects.